**Eligible leaf versions for a served event**

Leaf versions are the field schemas of entries in the Access Transparency transparency log (beta, Claude Compliance API). A verifier rebuilds an event under each version whose fields include all the optional fields served as strings, and under no other.

| Served event | Rebuild under |
| --- | --- |
| No optional field | `0x01` and `0x02` |
| String `user_profile_id` | `0x02` only |

In the first row, both entries hold identical JSON, but the first byte differs and so does the hash. The event verifies once its inclusion proof matches any one rebuilt leaf hash.